An engineering director at a travel booking company plans to build AI agents into his product. He needs low-level control for some features, ready infrastructure for others, and a way to govern it all across teams.

Claude Platform, which gives developers access to the Claude API to build AI-enabled products, services and agents, is organized by Anthropic into three layers that match those needs. Primitives are building blocks for integrating Claude, including the Messages API and tools, with full control over every layer. Harnesses and infrastructure cover what is needed to ship production-grade agents, including Claude Managed Agents. The third layer, which Anthropic calls the operating system, provides controls to deploy and manage agents across an organization, including authorization, governance and observability.